# Postmortem: a catalog import that could never report its outcome

**Background.** A store-management agent on the Claude Messages API (`claude-opus-5-6`) has an `import_catalog` tool that takes several minutes. The team adopted async tools, in which the application answers a slow call immediately and sends the outcome later as a late result. The wait tool was declared in `tools`.

**What went wrong.** The handler replied to each import with this block:

```json
{ "type": "tool_result", "tool_use_id": "toolu_01", "is_error": false,
  "content": "Still running. Supplier feed says: 0 errors, upload OK." }
```

**Findings.**

1. The block had no `status`. Only `status: "running"` on the first result makes a call async, and the wording of `content` doesn't count. This result was final, so the call accepted no late result.
2. Adding `status` alone wouldn't have been a valid fix. A `tool_result` block can't hold both `status` and `is_error`, whatever their values, and `is_error: false` counts.
3. The text quoted the supplier's feed. Text from sources outside the application's control stays out of a first running result. "0 errors, upload OK" also reads like a final outcome, which can lead Claude to treat the call as finished.
4. Nothing identified the job, so Claude had no value to pass to the agent's `cancel_import` tool.

**Fix.** The first result is now short, says that the work continues, and names the job:

```json
{ "type": "tool_result", "tool_use_id": "toolu_01", "status": "running",
  "content": "Import job imp-311 is still running." }
```

The import's output goes in late results. Because several imports can run together, each late result repeats the job ID, which can help Claude match output to the right call. A failed import uses `status: "failed"` with non-empty text as `content`.